Three agreements reached Darnell, a building contractor, in a single week, each in a different form. A supplier sent a PDF, a subcontractor sent a Word file with the DOCX extension, and a client typed the terms straight into an email. He wonders whether he must convert everything to one format before getting an automated review.

He does not. The `/review-contract` command in the LegalZoom plugin for Claude analyzes contracts supplied as PDF, DOCX or pasted text. Darnell can attach the supplier's PDF, attach the subcontractor's DOCX, and copy the client's terms from the email as pasted text. For each contract he types:

```
/review-contract
```

The result is an AI-driven risk assessment, which the plugin's listing says includes confidence scores and disclaimers that it does not constitute legal advice.